A tech lead named Oluwaseun committed a settings change so that everyone on her data team would get the same Claude Code add-on. A new analyst cloned the repository, opened Claude Code, and found that the add-on wasn't there.

Enabling a plugin and installing it are separate steps in Claude Code. A repository's `.claude/settings.json` can enable a plugin for everyone who opens the repository, but it doesn't install the plugin. When the plugin comes from an external source, such as a GitHub repository or an npm package, Claude Code doesn't download it until the person installs it.

The analyst therefore installs it himself from his shell, where `<marketplace>` is the catalog that the plugin comes from:

```shell
claude plugin install <name>@<marketplace> --scope project
```

He then runs `/reload-plugins` in his session, and the plugin is listed under **Installed** in the `/plugin` panel.